**Will switching from `strict` to `best_effort` let me continue a refused response when the request isn't continuable?**

It won't. Fallback credit (beta) has two redemption modes for retrying a refused Claude request on another model, and they differ on failed token checks and unavailable redemption. On this case they agree: a retry that continues the response of a request that can't be continued receives a 400 error under `strict` and under `best_effort`.

One consequence shows up in the outcome object, `usage.fallback_credit`. The reason `continuation_excluded` corresponds to this situation, but since the situation always ends in a 400 error, the API doesn't return that reason. Handle the 400 error in your client, and skip writing a branch for `continuation_excluded`.